**Is there a starting point for e-commerce agents, and does it lock me into one way of building?**

*We want an agent that helps shoppers, and maybe one for merchants later. I haven't decided whether to write the agent loop myself or use something hosted.*

Anthropic's "Commerce agent" guide for Claude Platform covers both kinds: you build shopping agents and merchant agents from an open-source blueprint. The blueprint is not tied to a single path. It runs on all three ways of building with Claude:

- The Messages API, where you write the agent loop yourself.
- The Claude Agent SDK, which provides the loop and tool execution in a process you operate.
- Claude Managed Agents, where Anthropic hosts the loop, tool execution, and runtime.